A paralegal at a small game studio had a trailer pulled from a video host after a copyright complaint, and the general counsel wants a formal request to restore it. She needs to know where the draft lands and whether she can read it first.

The `takedown` skill in the ip-legal plugin of Anthropic's claude-for-legal repository handles this in counter mode:

```
/ip-legal:takedown --counter
```

It drafts a counter-notice under 17 U.S.C. §512(g)(3), the DMCA response to a takedown. Its primary output goes to a versioned file:

```
<matter-folder>/takedown/<slug>/counter-notice-v<N>.md
```

That file holds the counter-notice content, prepared for submission through the service provider's counter-notice intake. The skill tells Claude to present the text in chat as plain text for review before committing it, so she reads the wording before it is written to the matter folder.